Text beyond 2,000 characters in a skill's description is cut off, and a long description is collapsed onto a single line, when the Claude Managed Agents beta announces skills from a GitHub repository mounted on an Anthropic-hosted (`anthropic_cloud`) environment. Files saved with CRLF endings cause no trouble. Leaving out the YAML header altogether doesn't hide a skill either: it appears under the name of its directory, with nothing in the description. These tolerances make up the repository skill scanner's lenient handling of `SKILL.md` frontmatter.